The iOS Meeting SDK architecture guide in the Zoom plugin, a partner-built Claude plugin in Anthropic's knowledge-work-plugins repository, gives three reasons for dividing an app into an app layer, a meeting orchestration layer, an SDK adapter layer and a backend signature/token service. The split "keeps security-critical logic server-side". It also stabilizes delegate/event ordering, and it makes upgrade drift easier to isolate.